A freelance science writer, Nkechi, has typed two sentences saying that a Claude user stole her article and that she wants it dealt with. Before sending it to Anthropic, she wonders whether that is enough.

It is not, because a written copyright infringement claim to Anthropic must contain six items:

1. A physical or electronic signature of the person authorized to act for the copyright owner.
2. A description of the copyrighted work allegedly infringed.
3. A description of where the allegedly infringing material is located on the platform.
4. Her contact information, such as address, telephone number and e-mail address.
5. A statement of good-faith belief that the use is not authorized by the copyright owner, its agent, or the law.
6. A statement, under penalty of perjury, that the information is accurate and that she is the owner or authorized to act on the owner's behalf.